**Our upload script encrypts everything with our team's own KMS key. Fine for review responses going into the Enterprise Frontier Safeguards bucket?**

It isn't. Anthropic cannot read a response encrypted under another KMS key. Write each response under `review-responses/` in the Enterprise Frontier Safeguards (EFS) S3 bucket and let the bucket's default encryption apply, which uses the key the setup file created.

The user who uploads needs these permissions in their own IAM policy:

- `s3:PutObject` on `review-responses/*`
- `kms:GenerateDataKey` on the bucket's key
- `kms:Decrypt` on the bucket's key

Change the script so that it doesn't name your team's key for these objects.